The `build-mcp-app` widget-templates reference, part of the mcp-server-dev plugin in anthropics/claude-plugins-official, gives a rule for the tool behind a display-only MCP app widget (a chart or preview that renders inline in chat and never calls `sendMessage`). The tool should return a text summary alongside the widget's data. That summary lets Claude keep reasoning while the user looks at the visual. In the chart template, the returned text begins with a summary line:

```typescript
text: `Revenue is up ${data.change}% over the ${range}. Chart rendered.\n\n` +
      JSON.stringify(data.points),
```